**`BetaManagedAgentsFileResource`**

`BetaManagedAgentsFileResource` is the object returned by the Claude API's beta Add Session Resource endpoint, `POST /v1/sessions/{session_id}/resources`. It describes the file resource that was added to the Managed Agents session. An example 200 response shows six fields, namely `id`, `created_at`, `file_id`, `mount_path`, `type` and `updated_at`:

```json
{
  "id": "sesrsc_011CZkZBJq5dWxk9fVLNcPht",
  "created_at": "2026-03-15T10:00:00Z",
  "file_id": "file_011CNha8iCJcU1wXNR6q4V8w",
  "mount_path": "/uploads/receipt.pdf",
  "type": "file",
  "updated_at": "2026-03-15T10:00:00Z"
}
```